**GSC (Search Console) Optimizer - Automations.app: An Overview**

GSC (Search Console) Optimizer - Automations.app is a plugin in the Claude marketplace on claude.com, where its listing offers an "Add to Claude" option. GSC is short for Google Search Console. The plugin contains 12 technical optimizer skills, and its listing names eight areas that they cover: property mapping, authorized read queries, pagination, data freshness, filters, GA4 alignment, bulk export and report QA. Three of the skills concern how Search Console data is reached and retrieved.

Access is the subject of `gsc-api-access-and-revocation`. This skill reviews Search Console OAuth scopes, property permissions, grant isolation, revocation and allowlists of authorized read operations. According to the listing, it is intended for designing or troubleshooting a GSC API or MCP connector.

Retrieval in pages belongs to `gsc-api-bounded-pagination`. Pagination means fetching a result set in successive portions, and this skill plans it using `rowLimit` and `startRow`. The plan it produces is for a daily Search Analytics extraction that can be reproduced, and it includes a request budget along with boundaries for retry and deduplication. Paginated query results are one of the uses that the listing gives for it.

Bulk data falls to `gsc-api-bulk-export-contract`, which audits a Search Console bulk-export dataset that has already been authorized. The audit covers the dataset's daily partitions, its table grain, any missing exports and cost-safe query planning. Large exports are among the situations for which the listing recommends it.

Each of the three does a different kind of work: the access skill reviews, the pagination skill plans and the bulk-export skill audits.